**Troubleshooting guide: missing or black video in the Zoom Video SDK for Web**

Find the symptom, then apply the fix from the video-rendering guide in the partner-built Zoom plugin for Claude. Here `client` is the SDK client and `stream` is the media stream from `client.getMediaStream()`.

**Remote video never appears.** The guide states that listening to `peer-video-state-change` is required for remote video. Register a handler with `client.on` and call `attachVideo()` when the action is `'Start'`.

**Only people who were there before you are missing.** An app that joins mid-session gets no `peer-video-state-change` events for participants whose video was already on. Render them manually by looping over `client.getAllUser()` and attaching those with `bVideoOn` set.

**Your own tile went black after turning off the camera.** `await stream.stopVideo()` ends capture, and the attached element shows black or a placeholder afterward. Call `stream.detachVideo()` with `client.getCurrentUserInfo().userId` to clean up.

**You need to show many videos at once.** Check the device. `stream.getMaxRenderableVideos()` gives the number it can render, and `stream.isSupportMultipleVideos()` says whether multiple rendering is supported. Without that support the device handles fewer simultaneous videos, and the guide suggests considering active speaker mode.

**`attachVideo()` throws.** The guide's `safeAttachVideo` wrapper reads `error.type`. `INVALID_OPERATION` indicates that the user may have stopped video or may not be in the session, and the function returns null. `INTERNAL_ERROR` is an SDK internal error, handled with a 1000 ms wait and a single retry:

```javascript
} else if (error.type === 'INTERNAL_ERROR') {
  await new Promise(r => setTimeout(r, 1000));
  return stream.attachVideo(userId, quality);
}
```